To fetch a file that Claude generated with the code execution tool and that is stored in the Files API, call the download method for your language. Java and Rust use `client.files().download()`, PHP uses `$client->files->download()`, and C# and Go use `client.Files.Download()`. In Python, TypeScript and Ruby the method is `client.files.download()`, while the CLI command is `ant files download`. All of them correspond to the HTTP endpoint `GET /v1/files/{file_id}/content`.